A facilities coordinator wants to move the customer support team closer to the product team. He worries that trying out a new seating layout will disturb what employees see today or wipe out reservations people have already made.

Scenario planning in the Robin (Workplace) integration for Claude fits this case. It is meant for workplace teams with Robin's planning permissions, Robin being the platform that manages the company's desks. Scenario planning drafts seat assignments on a building's floor plan without touching the live plan, so he can experiment with the layout in a draft.

Before committing, he can review exactly what would change, including any bookings the draft would cancel. He can invite collaborators, such as the two team managers, to review the draft. When he is ready, he publishes it to the live floor plan.